Lena's host application knows things about tool results that the raw output does not show, for example that a query ran against a disposable test database. Her agent runs in auto mode, where a classifier makes permission decisions, and she wants that classifier to have the same background.

A `PostToolUse` hook in the Claude Agent SDK for TypeScript can supply it. Version 0.3.236 let these hooks return `hookSpecificOutput.classifierContext`, a short note about a tool call's result. The auto mode permission classifier reads the note alongside that result.

Lena registers a `PostToolUse` hook for her database tool and sets `classifierContext` inside `hookSpecificOutput` to a brief sentence such as "This result came from the disposable test database." The note is host-asserted, meaning it is her application's own statement about the result, and it is meant to be short.